On Monday, an IT administrator at a publishing house switched on Claude Cowork for the whole Claude Enterprise organization. By noon one editor was using it, while the editor at the next desk could not find it and filed a ticket.

The difference between them is their role type. In Claude Enterprise, a surface is a place where members use Claude, and Claude Cowork is one. Members on the built-in roles get every surface that is switched on for the organization. A member on a Custom role gets a surface only when it is granted to that role.

The first editor is on a built-in role, so the organization switch was enough. The second is on a Custom role that was never granted Claude Cowork. The administrator closes the ticket by attaching Claude Cowork to the role applied to the second editor's group.